# Worked example: a Claude Code `/rewind` that skipped two files

Priya asks Claude Code to restyle a component library on her Mac, dislikes the result, and uses `/rewind` to restore the code to an earlier checkpoint. Claude Code replies with a message beginning `Restored the code, but skipped 2 files` and lists these paths:

```text
packages/ui/button.ts
packages/ui/theme.ts
```

This message is a warning. Claude Code skipped those two tracked paths instead of writing or deleting through them and left them untouched. It differs from `No files were restored`, the error that means the restore put nothing back.

Both paths were listed, so Priya knows where to look. Had the list been incomplete, she would have turned on debug logging with `/debug` before restoring again and then found each skipped path in `~/.claude/debug/<session-id>.txt`. The warning text itself suggests running with `--debug` for the paths.

Links are one reason for a skip, so she checks for them with two commands that work on macOS and Linux:

```bash
find . -type l              # symlinks
find . -type f -links +1    # hard-linked files
```

The output shows that both paths go through a link that her own pnpm setup created. Since she made the link, she can either ask Claude to reverse its edits to those files or edit them herself, and she asks Claude to reverse them. A link she had not created would have called for a different step: inspecting the path before trusting its contents.